**Q: I came across something from Anthropic involving Shortcut and Hex. Is it a written case study or a video, and what is it about?**

It is a webinar, offered on demand, with the title "Building Products on Claude Opus 4.6 — A Customer Success Story with Shortcut and Hex." Anthropic presents it as an inside look at how two companies, Shortcut and Hex, are using the Claude Opus 4.6 model to power sophisticated, complex AI experiences. The perspective comes from two product builders, one from each company, who according to Anthropic have gone deep on Opus 4.6 in production. They talk about what makes the model powerful for their use cases, which challenges they navigated, and which design decisions made the difference.